A wedding seating-chart app assembles its `messages` array with a helper that gathers all control entries at the top of the list. The team now wants Claude Sonnet 5.6 to ease off once the chart is final, and the helper would hoist that entry to the top too.

Per-message effort (beta, header `mid-conversation-output-config-2026-07-01`) expects the opposite. Its effort-only message is added after everything already sent to the API, and it stays at that position on every later request:

```json
{"role": "system", "content": [], "output_config": {"effort": "low"}}
```

On models with preserved thinking, inserting it earlier, moving it or removing it invalidates the thinking blocks after it. One more rule applies if the app also sends a `system` message with content next to it: both must follow the placement rules for mid-conversation system messages.